An engineering manager at a game studio reviews the team's Claude activity logs. Producers' tasks from their laptops all appear, but a programmer who spent the week in the Code tab of Claude Desktop shows nothing for that work.

Nothing is broken. Cowork's OpenTelemetry monitoring, available on Team and Enterprise plans, exports events to a collector, the server configured under **Monitoring** in **Organization settings > Data and privacy**. Those collector settings apply to every Cowork session that runs on a user's computer in Claude Desktop. They don't apply to Code tab sessions, so the programmer's work there isn't covered by them.

For the Cowork sessions on users' computers, monitoring requires Claude desktop app version 1.1.4173 or later. By default the exporter runs on the user's device, so the collector must be reachable from that device.